While testing a lab tool that hands sensor readings to an agent, a developer writes an assertion that the file attached to the new session has the same ID as the file he uploaded. The assertion fails, and he suspects that the wrong file was attached.

Nothing is wrong. When Claude Managed Agents creates a session with a mounted file, it makes a session-scoped copy, meaning a copy that belongs to that session. The copy gets its own `file_id`. In the TypeScript SDK:

```ts
const uploaded = await client.beta.files.upload({ file })
const session = await client.beta.sessions.create({
  /* ... */
  resources: [{ type: 'file', file_id: uploaded.id, mount_path: '/data.csv' }],
})
// session.resources[0].file_id !== uploaded.id
```

`uploaded.id` identifies the original upload, and `session.resources[0].file_id` identifies the session's copy. His test should expect two different values and should use `uploaded.id` whenever it means the original file.